A board-game companion app sends a long rulebook to Claude with each player question and wants to stop paying full price to have it reread. Some groups ask questions every minute, while others pause for twenty minutes between them.

Prompt caching on the Claude API fits this. The developer adds a breakpoint, a `cache_control` field on a content block, marking the end of the prefix to be cached. Its TTL (time to live) sets how long the entry lasts, and there are two forms:

```json
"cache_control": {"type": "ephemeral"}
```

```json
"cache_control": {"type": "ephemeral", "ttl": "1h"}
```

The first gives the default 5-minute TTL, suited to rapid questions. The second requests the 1-hour TTL, which survives the longer pauses but costs more to write. In both cases `type` is `"ephemeral"`; only the `ttl` field differs.